An elevator maintenance company's reviewer reads `messages[0]` to find what Claude is about to do, and its developer wonders why the technician's question isn't in the same request.

In Inference hooks (Claude Enterprise only), the tool call frame sent to the AI security server omits earlier conversation, because the prompt frame sent before that model call already carried it. `messages` holds the `assistant` message Claude just produced: any `text` blocks, plus one `tool_use` block per listed call, in the order the model produced them. The protocol may later add earlier messages in front, so the Python handler should take the last entry:

```python
latest = frame["messages"][-1]
```

To find the technician's question, the developer can use `session_id`, which is the same on both frames where it is set. `request_id` won't link them, since each frame has its own opaque value.